A junior analyst has just received a freshly built Excel forecast and must decide whether it can be trusted before a senior colleague opens it. She wants to know what was tested first.

If the workbook came from the equity-research initiating-coverage skill in Anthropic's GitHub repository anthropics/financial-services, the answer is Step 9 (Quality Check) of Task 2 (Financial Modeling). Step 9 is a 10-item checklist for verifying model integrity. Its first five items tell Claude to:

1. Test formulas by spot-checking calculations.
2. Change an assumption and verify that the model updates correctly.
3. Test scenario switching among the Bull, Base and Bear cases.
4. Verify the color coding: blue for hardcoded inputs, black for formulas, green for links to other sheets.
5. Check that the balance sheet balances for all years, meaning total assets equal total liabilities plus equity.

The analyst can repeat the same five tests herself.